Each morning a shift supervisor reads out how many orders shipped, what share ran late and how many of the machines were down. He wants to know where those numbers would come from if the Claude for Manufacturing plugin, from Anthropic's `claude-plugins-official` repository, prepared them.

The core rule in the plugin's shared file `computed-figures.md` answers him: every count, total, ratio, percentage and "N of M" in user-facing output is produced by code run over the data in the current session and printed from that result. In the file's words, "A number is never retyped, rounded from memory, or paraphrased." The reason is a known failure in which a skill does the work correctly and then writes the summary from memory, stating wrong figures confidently. For the supervisor, a late-order percentage is meant to be the printed output of code run over that session's data.